A redirect loop is a risk in connector sign-up with Claude (beta) if your authorization server sends the person off to sign in with Claude every time it looks at the same saved authorization request. The safeguard is a count of one per request: for each request from Claude that your server has stored, it responds only once to the parameter asking it to bypass the login form. That parameter is `idp_hint=claude`.